Camille builds dashboards at a retailer whose IT department manages Claude Code centrally. She gives Claude a well-formed `wss://` address for a public currency feed and asks it to report each update. The connection is denied, even though the host is on the open internet.

Claude would open this feed with the Monitor tool, which can watch a WebSocket in the background. Besides blocking private, link-local, and cloud-metadata addresses, Claude Code denies these watches based on two settings:

- Any host listed in `sandbox.network.deniedDomains` is denied.
- When `allowManagedDomainsOnly` is set in managed settings, any host outside the managed allowlist is denied.

Camille can check whether the feed's host appears in the denied domains. If it doesn't and `allowManagedDomainsOnly` is set, the host has to be on the managed allowlist, so she asks IT to add it.